**Q: We run some self-hosted environments and some cloud ones. I assumed the Claude API gives back a different object type for each, so I was going to write two response classes. Is that right?**

No, one resource type covers both. The Claude API's beta Get Environment endpoint, `GET /v1/environments/{environment_id}`, returns a `BetaEnvironment` object. That object is a unified Environment resource for cloud environments and self-hosted environments alike, so the declared return type of the call is the same for either kind.

In Anthropic's example response, which shows a cloud environment, the top-level `type` is `"environment"`, while the value `"cloud"` appears one level down, in the `type` field of the `config` object.